**Loop first, then `.Aggregate()` on the same stream: safe?**

*Reviewing a pull request that uses the Claude API C# SDK. The author iterates over a stream to show progress and then calls `.Aggregate()` on it for the final message. They say the events are already downloaded, so the second step is free. Should I approve?*

Ask for a change. In this SDK each pass over a stream sends a new request, so the loop and the later `.Aggregate()` amount to two requests. Pick one approach per stream. Use `.Aggregate()` alone when only the final `Message` matters. Because this code shows progress, it should collect events in its single loop:

```csharp
var aggregator = new MessageContentAggregator();
await foreach (RawMessageStreamEvent streamEvent in client.Messages.CreateStreaming(parameters).CollectAsync(aggregator))
{
    // show progress
}
Message message = aggregator.Message();
```